**Time in the Compliance API Activity Feed**

Four separate rules about time govern the Activity Feed, the Compliance API's record of organization activity at `GET /v1/compliance/activities`.

The first is the delay at the recent end. An activity is normally queryable within 1 minute of occurring. Some `ccr_session_deleted` activities take longer than that, and Security posture activities can take longer as well.

The second rule bounds the old end. Activities are retained for 6 years, yet the record opens only when the organization first enables the Compliance API, because earlier activity is not backfilled. Access Transparency events differ: for an enrolled organization they are recorded even while the Compliance API is off, so some of them can carry dates before first enablement.

Selection is the third. Each activity has a `created_at` timestamp, and four dotted sub-parameters bound it: `created_at.gte`, `created_at.gt`, `created_at.lte`, and `created_at.lt`. A lower and an upper bound together form a window, and the window can sit alongside other filters such as activity type. This request asks for chat creations during April 2026:

```bash
curl --fail-with-body -sS -G \
  "https://api.anthropic.com/v1/compliance/activities" \
  --data-urlencode "activity_types[]=claude_chat_created" \
  --data-urlencode "created_at.gte=2026-04-01T00:00:00Z" \
  --data-urlencode "created_at.lt=2026-05-01T00:00:00Z" \
  -H "x-api-key: $ANTHROPIC_COMPLIANCE_ACCESS_KEY" \
  -H "anthropic-version: 2026-10-21"
```

The last rule is order. Results arrive newest first, and the activity ID breaks ties between equal `created_at` values. A single response carries at most `limit` activities, which is 100 unless you set it and cannot exceed 5,000, so the first response to the request above holds the latest part of April.